The `/demand-draft` skill, part of the litigation-legal plugin in Anthropic's claude-for-legal GitHub repository, picks a template for a demand letter by looking first for a seed doc, a document listed for a given type of demand. It checks the seed-doc table under Demand-letter practice in `~/.claude/plugins/config/claude-for-legal/litigation-legal/CLAUDE.md` for the demand type recorded in the intake. When a seed doc is provided, the skill tells Claude to read it and match its structure, tone, signature block, privilege markings and typical section ordering. In the skill's words, "The seed doc is the template."